Whether a firm intends to bid for a particular product, how it responds to bid invitations, and what specific contractual arrangements exist are subjects that Model Context Protocol participants may not raise in project meetings, calls or forums. Shifts in industry capacity, production or inventories, whether actual or forecast, are barred too. The MCP Antitrust Policy forbids both real discussion of these topics and anything that looks like it.